Calls from Claude to a car rental company's fleet tools are all failing. During the investigation of a leaked credential, an administrator sees that the company's own certificate entry has been revoked as well. Two repairs are waiting, and the engineer asks which comes first.

For a Claude Enterprise MCP tunnel, the order is fixed when a connect token leaked and the tunnel's certificate authority (CA) was revoked. New connect tokens go out first: an Owner creates one under **Connect tokens** for each cluster or host that used the leaked token, and the engineer deploys them on Helm or Docker Compose. After that, the engineer replaces the revoked CA. Calls keep failing until the CA replacement is done, so failed requests between the two repairs are expected.